**`thread_not_found` doubles as the late-result support signal**

The code `thread_not_found` does more than report expiry on Claude Messages API message threads (beta, header `message-threads-2026-08-12`). Certain threads take no late results whatsoever, a late result being the delayed outcome of an async tool call. Nothing announces this beforehand. You find out only when a continue request carrying such a result returns this 404, and the error gives no reason. Recover by replaying from your own copy in a new create request that includes the result.